Five groups of endpoints mark the limit of what an administrator can call here. Workspaces can be created, fetched, listed, updated, and archived (`/v1/organizations/workspaces`). Customer-managed encryption keys (CMEK) can be registered, fetched, listed, updated, and deleted (`/v1/organizations/external_keys`), and a key is validated when attached to a workspace. The Compliance API setting can be read and updated (`/v1/organizations/compliance_settings`). Usage and cost come from the beta `/v1/organizations/analytics/usage` and `/v1/organizations/analytics/cost`. Telemetry destination endpoints complete the set, which is the whole Admin API on Claude Platform on AWS.